The scientific-problem-selection skill, found in the bio-research plugin of Anthropic's anthropics/knowledge-work-plugins repository, describes itself as "a conversational framework for systematic scientific problem selection." The framework has a published basis: Fischbach & Walsh's "Problem choice and decision trees in science and engineering," which appeared in Cell in 2024. The skill works as a dialogue in which Claude asks a scientist questions and guides them through the framework.